**My `for await` over `query()` printed a result and then just sat there. Shouldn't the loop exit on the first result? TypeScript Agent SDK, prompt is an async generator.**

With streaming input it doesn't have to. One `for await` loop over `query()` covers the whole session and yields each response's messages in order, so a result message marks the end of one response and more responses may follow. The loop ends after the last response's result message, once your prompt generator has returned.

If the generator is still waiting for another user message, the loop stays open. Make the generator `return` when input is finished, for example when the user closes the chat, and the loop ends after the final result.